The review comment produced by Anthropic's Code Review Plugin opens with a "Code review" heading and states how many issues were found. It then numbers the issues, giving each a reason (such as the CLAUDE.md guideline it violates or the cause of the bug) and a GitHub link with the full commit SHA and line range. The README's example, shortened here to its first issue, reads:

```markdown
## Code review

Found 3 issues:

1. Missing error handling for OAuth callback (CLAUDE.md says "Always handle OAuth errors")

https://github.com/owner/repo/blob/abc123.../src/auth.ts#L67-L72
```